Early removal of the first install is a conditional step in changing the certificate option of an MCP tunnel in Claude Enterprise. It means removing the running install before its replacement, the second install, is set up. Do it only if all three conditions are true: the second install needs a certificate authority (CA) that isn't on the tunnel yet, another install uses the tunnel's second CA, and no other install, except added hosts, shares the first install's CA. Otherwise, skip the step.